**RBAC Groups in the Claude API: what the list endpoint does**

The Claude API has an endpoint named List RBAC Groups, which returns the RBAC Groups that exist in a Claude Enterprise tenant. It is called with the HTTP method GET at the path `/v1/organizations/rbac_groups`. Access is limited by plan: only Claude Enterprise organizations can use the RBAC Groups API, so an organization without Claude Enterprise cannot use this endpoint.

A response from List RBAC Groups is a JSON object with three fields at its top level. The first, `data`, is an array of `RBACGroup` objects, one per group on the page. The second, `has_more`, is a boolean. The third, `next_page`, is either a string or null. The groups live in `data`, while the other two fields deal with paging through a longer list.

The example 200 response for the endpoint contains one group, shown here as an element of `data`:

```json
{
  "id": "rbac_group_012rppKaSVsmTo6NqRDXQXNF",
  "created_at": "2024-10-30T23:58:27.427722Z",
  "name": "Engineering",
  "role_ids": [
    "rbac_role_016J8xVtKpDq3Wy9ZmN2hR4s"
  ],
  "source_type": "direct",
  "type": "rbac_group",
  "updated_at": "2024-10-30T23:58:27.427722Z"
}
```

Seven fields appear on this object: `id`, `created_at`, `name`, `role_ids`, `source_type`, `type` and `updated_at`. The group is called "Engineering". Its `type` is `"rbac_group"` and its `source_type` is `"direct"`. Two ID prefixes are visible in the example: the group's own `id` begins with `rbac_group_`, and the single entry in the `role_ids` array begins with `rbac_role_`.